`get_table_semantics` and `get_column_semantics` appear in the tool list of Collibra's MCP server, the connector that the Collibra plugin in the Claude marketplace uses to link AI assistants to an enterprise data intelligence platform. The listing states that the server retrieves semantic context for tables and columns, and the two tool names match those two levels.